**Q: `sandbox_egress_restricted` in the Anthropic C# SDK: since when, and on which calls?**

It came in two steps, both in the Admin API. Version 13.7.0 (2026-11-09) added the `sandbox_egress_restricted` error to Admin API write methods. Version 13.11.0 (2026-11-19) then added the same error to Admin API plugin methods. A package from 13.7.0 through 13.10.0 therefore has the first addition but predates the second, and 13.11.0 was the first release to include both.

Version 13.11.0 also added Claude Code managed settings to the Admin API, so it is the minimum version if your C# code needs to work with those settings too.